**Reference card: where a Claude Enterprise MCP tunnel keeps the items that a CA switch touches**

Moving an MCP tunnel install onto a certificate authority (CA) that setup added involves a CA certificate, a server certificate and setup tokens. Their locations depend on the deployment tool.

| Item | Helm | Docker Compose |
|---|---|---|
| Stored CA | Key `ca.crt` in the `mcp-tunnel` Secret | `data/ca.crt` |
| Stored server certificate | Key `tls.crt` in the same Secret | `data/tls.crt` |
| Setup token | `tunnel-setup` Secret | Pasted at a prompt |

**Reading the CA on Helm.** This command writes the CA to a local file. An existing `ca.crt` in the working directory is overwritten.

```bash
kubectl -n mcp-tunnel get secret mcp-tunnel -o jsonpath='{.data.ca\.crt}' | base64 -d > ca.crt
```

**Checking the pair.** Either deployment proves that the stored CA signed the stored server certificate with OpenSSL 3 and `openssl verify -no-CApath -no-CAstore -CAfile <ca.crt>`. On Docker Compose no export is needed; run the check from the deployment directory on the first host:

```bash
sudo openssl verify -no-CApath -no-CAstore -CAfile data/ca.crt data/tls.crt
```

`OK` is the only result that allows the switch to proceed. After any other result, revoke nothing.

**What to remove at the end.** An Owner (Owner or Primary Owner) goes to **Setup tokens** on the tunnel's page in claude.ai and revokes each token obtained for this install, skipping those already revoked. Helm installs delete a leftover token Secret as well:

```bash
kubectl -n mcp-tunnel delete secret tunnel-setup --ignore-not-found
```

The `mcp-tunnel` Secret and `data/` are different: keep them when running setup, since they can hold a CA already on the tunnel. Replace `mcp-tunnel` with your install name if it differs. A research preview tunnel must be on release 3.0.0 or later for these steps to apply.